# How to report open tabs with a `browser_state` block

With the Claude API's browser use tool (`browser_toolset_20260801`), Claude refers to tabs by `tab_id`, and your application is the source of truth for which tabs exist. You report them in a `browser_state` content block inside a `tool_result`. Claude never receives the block itself. The API turns `tabs`, and any download entries in `state_changes`, into the text that Claude reads.

1. **Assign each tab an identifier.** Any stable string works, such as your automation library's page identifier or your own counter. Don't reuse a `tab_id` while an earlier result still lists a tab with that identifier as open.
2. **List every tab that is open after the call.** `tabs` is a full inventory, not a delta. An empty list is allowed. A non-empty list has exactly one entry with `"active": true`.
3. **Add side effects, if there are any.** `state_changes` holds download events and one `tab_opened` entry for each tab that the call opened and that is still open when the call completes. That `tab_id` must appear in `tabs` too. With nothing to report, leave the field out, because an empty array is rejected.
4. **Attach the block only where it's allowed.** It belongs only on results that answer a browser member call, at most once per `tool_result`, and never on a result with `is_error: true`. Omitting the block is how you say that there is no tab state to report.

A block for two open tabs and no side effects:

```json
{
  "type": "browser_state",
  "tabs": [
    {
      "tab_id": "tab-1",
      "title": "Documentation",
      "url": "https://example.com/docs",
      "active": true
    },
    { "tab_id": "tab-2", "title": "Pricing", "url": "https://example.com/pricing" }
  ]
}
```